How much may go into a single round? A developer tuning a Claude-powered vet-clinic appointment bot suspects that it fails because it books before asking which animal the visit is for. Fixing that touches the system prompt and two tool descriptions. She would also like to shorten the greeting while she is there.

Eval hill-climbing, the iterative improvement of a Claude app against a fixed eval, follows the rule "one idea per round". An idea is one hypothesis about why cases fail, and its patch may touch several places. Her three booking edits test a single hypothesis, so they belong together in one round.

The greeting is unrelated and waits for a round of its own. Stacking it on top would be untracked bundling: after a gain she could not tell which edit did the work, and after a loss she could not tell which one to revert.